**Can I cancel a pending advisor call by leaving the tool out?**

*A turn paused before the advisor ran, and my call budget is already spent. My plan is to resend with the advisor removed so the consultation gets skipped.*

That request is rejected with a 400 `invalid_request_error`. After a `pause_turn` with a pending call, the history contains the advisor's `server_tool_use` block and no matching `advisor_tool_result`. With the tool missing from `tools`, that block has no definition to run against.

The rule for the Claude API's advisor tool (beta, header `advisor-tool-2026-03-01`) is to include it whenever a call is pending. Resume with the same tool, let the call run, and drop the tool in a later request. If the history has thinking blocks, that removal invalidates them and can cause a 400 error.